`material` is a required line-item field on the intake form of the claude-for-manufacturing plugin, typed as a string or null. It is null when the customer never stated a material for that part. The `quote-build` skill, which consumes the form, then blocks that line. The block does not stop the whole quote: the other lines are quoted, and the affected one is listed as blocked.